The Anthropic account team handles much of Enterprise Frontier Safeguards (EFS) setup on Claude Platform on AWS and Claude Models on Google Cloud (Anthropic managed):

- It confirms that an organization can offer EFS to customers and supplies the remaining setup steps.
- It replaces the Verification Portal as the route for internal-organization use.
- It is asked about one user profile for a whole application before any profiles are created.
- It provides the steps for a customer's own bucket and key before the customer creates anything.
- It can send the eligibility list file.